Staff at a coworking space operator type website names into a request form, and the developer behind it wants to catch bad input before sending it on as an access rule for Claude. The rules are domain entries in the Claude Tag API, a beta available only to Claude Enterprise organizations, and each item in `match.hosts` has to take one of three forms: an exact host such as `example.com`, a subdomain wildcard such as `*.example.com`, or `*` for every host.

The form's checks follow from what the API doesn't accept. A host can't include a scheme, a port or a path, which rules out `https://rooms.example.com`, `rooms.example.com:443` and `rooms.example.com/book`. Ports and paths have their own fields, `ports` and `path_patterns`. The API also refuses a name with no dot, like `localhost`, and a wildcard over a top-level domain, like `*.com`. A `*` works only in an allow entry that has no other host.